**My nightly job runs `claude -p` with nobody watching. What should I do about permission prompts?**

Tell Claude Code that no one can answer them by setting `--permission-prompts` to `none`. Claude Code then denies the prompts:

```bash
claude -p --permission-prompts none "query"
```

The `--permission-prompts` flag controls who answers permission prompts in print mode, the non-interactive mode started with `-p`. Its default value is `host`, under which Claude Code passes prompts to the Agent SDK host or to the MCP tool named with `--permission-prompt-tool`. Note that `none` results in denial, not approval.